`self_hosted` environments in Claude Managed Agents execute tools in your container, yet three kinds of data still reach Anthropic or are stored there:

- Tool inputs and outputs, which flow to Anthropic's control plane so the model can see results.
- The agent's skills, which Anthropic stores and copies into your sandbox for the session.
- The contents of attached memory stores, which are stored and copied the same way, with memory changes syncing back to Anthropic.

The sandbox's filesystem contents and network egress otherwise stay in your environment.